Whether a reference module gets imported or ported depends on the language of the commerce agent being brought onto anthropics/commerce-agents. A Python agent takes the module straight from the reference package and retires the version it had written itself. An agent written in any other language receives a port that keeps the module's name, in the way `/scaffold-commerce-agent` lays out. This is the rule that `/review-commerce-agent`, a commerce-builder plugin command for Claude Code, applies when converting a row that the user picked.